Execution of a custom tool happens in the client's own code in Claude Managed Agents (beta), so the client must learn which tool to run, with what arguments, and under which call ID. For a `deploy` tool, `event.name` is `"deploy"`, `event.input` carries the arguments (such as `branch`) that are handed to the deploy function, and `event.id` is held until the work ends. That ID then becomes the `custom_tool_use_id` of a `user.custom_tool_result` event. All three values come from the `agent.custom_tool_use` event on the session's stream.